The `Cutting data` table is one of two places where the `quote-build` skill in Anthropic's Claude for Manufacturing plugin finds cutting data. It sits in the Plant context's `### Machining data` section and has the columns Material, Tool class, SFM, Chip load ipt and Basis. The alternative is a single line:

```
Fusion tool library: <name>
```

With neither present, both routes for deriving hours from geometry suffer. The CAM path runs on library feeds, so every operation is `fusion_default` at rung 4, the lowest rung of the hours ladder, and the feature path cannot compute a cut time.